**GitLab merge requests in the status line**

With a GitLab remote and Claude Code v2.1.234 or later, a status line script receives the current branch's open merge request in the same `pr` fields that otherwise describe a pull request, with the merge request number in `pr.number`. A draft gets the `review_state` value `draft`, one that GitLab reports as mergeable gets `approved`, and every other open state gets `pending`. To distinguish this case from GitHub, look at `pr.kind` in the stdin JSON: it is `mr` for a merge request and missing for a GitHub pull request.